**`PostToolUse` hooks (Claude Agent SDK)**

`PostToolUse` is the hook event that runs a script after a matching tool call completes. Each entry in the settings file pairs a `matcher`, naming the tool, with the command to run. The Claude Cookbook chief of staff example places this configuration in `.claude/settings.local.json`:

```json
"hooks": {
  "PostToolUse": [
    {
      "matcher": "Write",
      "hooks": [
        {
          "type": "command",
          "command": "$CLAUDE_PROJECT_DIR/.claude/hooks/report-tracker.py"
        }
      ]
    }
  ]
}
```

It also adds a second entry with `"matcher": "Edit"`, so that both Write and Edit operations on financial reports are logged for audit and compliance.